**Capping spend in Claude Managed Agents**

A developer who wants to limit what an agent spends in Claude Managed Agents should use session budgets. The Messages API's beta `task_budget` setting, an advisory token target for a full agentic loop, isn't an option there. That setting is likewise absent from Claude Code and from Cowork. It applies to Messages API requests that use a supported model, such as Claude Opus 5.6, together with the `task-budgets-2026-03-13` beta header.